A column that is 98% numbers yet contains 3 text entries is a mixed-type column. An empty cell inside an otherwise-populated column is a blank. Two rows can be duplicates by matching exactly, or near-duplicates when only case or whitespace sets them apart. Claude searches a spreadsheet for all of these when following clean-data-xls, a skill in the financial-analysis vertical plugin of the anthropics/financial-services GitHub repository.